Once exit tickets from a differentiated math lesson are sorted, each pile of students needs a follow-up. Those who passed (Got it) are pointed toward the forward standard or an upcoming lesson. Students marked Almost there receive a targeted small-group or conferring move aimed at a specific gap. The Needs re-teaching group gets a specific reteach strategy, or a Tier 2/3 flag if the gap is persistent. Claude records these moves in the Next Steps section of the teacher plan, following the math reference of the `k12-lesson-differentiation` skill in anthropics/k12-teacher-skills.